**Session events and resources in Managed Agents (TypeScript SDK, beta)**

In the Anthropic TypeScript SDK, Managed Agents is a beta API, so its methods sit under `client.beta`. A session is identified by a session ID. Two of the collections nested beneath it are events, which can be sent, listed and streamed, and resources, which are attached to it.

Events belong to `client.beta.sessions.events`. This namespace has three methods, `list`, `send` and `stream`, and all of them take `sessionID` first.

| Method | HTTP request | Returns |
|---|---|---|
| `send(sessionID, { ...params })` | POST /v1/sessions/{session_id}/events | `BetaManagedAgentsSendSessionEvents` |
| `list(sessionID, { ...params })` | GET /v1/sessions/{session_id}/events | `BetaManagedAgentsSessionEventsPageCursor` |
| `stream(sessionID, { ...params })` | GET /v1/sessions/{session_id}/events/stream | `BetaManagedAgentsStreamSessionEvents` |

Sending and listing share one path and differ only in the verb: POST delivers events to the session, and GET reads them back as a cursor page. Streaming appends `/stream` to that path.

Resources repeat the shared-path pattern. `client.beta.sessions.resources.add(sessionID, { ...params })` attaches a resource through POST /v1/sessions/{session_id}/resources and gives back a `BetaManagedAgentsFileResource`. The method name is `add`; many other collections in the SDK use `create`, but session resources do not. A GET on the same path, issued by `client.beta.sessions.resources.list(sessionID, { ...params })`, returns `BetaManagedAgentsSessionResourcesPageCursor`.

In the code below, `client` is an SDK client and each params variable holds the options for that call:

```ts
await client.beta.sessions.resources.add(sessionID, { ...resourceParams });
await client.beta.sessions.events.send(sessionID, { ...sendParams });
const stream = await client.beta.sessions.events.stream(sessionID, { ...streamParams });
```